**Q: Batch job: thousands of unrelated articles, each sent to Claude once, article text first, no shared preamble. A teammate says turn on prompt caching. Worth it?**

No, leave `cache_control` off. A cache read on the Claude API happens only when a later request begins with the same prefix that an earlier one wrote. Your prompts diverge from the beginning, and when the first 1K tokens differ per request there's no reusable prefix at all. With a marker, each call would pay the cache-write premium for an entry that no other call ever reads.

Caching suits a different shape: many requests that open with a large fixed preamble, such as instructions or few-shot examples, with the breakpoint at the end of that shared part.